A data analyst has connected several MCP tools to Claude Code. Her tasks often need the answer from one tool fed into another, and she would prefer that Claude not read every intermediate result in full.

Code Mode, an experimental opt-in in Claude Code announced on November 12, 2026, addresses this. In Code Mode, Claude writes JavaScript, and that code can do three things relevant to her work. It can call MCP tools. It can use one result in the next call. It can return only the part Claude needs to read.

The trimming comes from the third ability: the code passes results between calls and hands back a selected piece, so less tool output reaches Claude. Code Mode is off by default and may change or be removed in any release.